Webhook events for deployment lifecycle changes are grouped under the name Deployment events in Claude Managed Agents (beta). Each time a scheduled deployment, an agent run on a cron schedule, is paused, unpaused or archived, the platform emits one of these events. An application that receives them can respond to the change without repeatedly asking the API for the deployment's state.